**`cited_text` is longer than any chunk I sent. How?**

*I assumed one citation meant one text block. My `search_result` has short blocks, but a citation from Claude's Messages API came back with a long passage.*

One `search_result_location` citation can span a run of consecutive blocks. When it does, `cited_text` is the full text of all of them, concatenated. Check the range: `start_block_index: 0` with `end_block_index: 3` covers blocks 0, 1 and 2 of that result's `content` array, because the end index is exclusive.

The lower limit is one block. Since `end_block_index` is always greater than `start_block_index`, a citation with an empty range doesn't occur, so your code should handle one or more blocks and never zero.